The email address, name, and profile picture of a user in a Claude Platform organization stay under Anthropic's key as account data, including after CMEK (customer-managed encryption keys) is set up. Separately, there are three narrow cases in which Anthropic can keep specific records. These are called preserved records, and they likewise use Anthropic's key instead of the customer's.